Teams that route Claude API traffic through a gateway or proxy by way of an environment variable need an extra precaution when Terraform manages organization resources such as service accounts. The beta Anthropic provider may deliver the admin token to whatever proxy that variable names. The variable is `ANTHROPIC_BASE_URL`, and the precaution is to begin every Terraform command (plan, apply and destroy alike) with `env -u ANTHROPIC_BASE_URL`.